**Q: I figured that running Claude Code in auto mode on Amazon Bedrock means nothing reviews what Claude does unless I opt in. True?**

No, the review is on by default. In auto mode, Claude Code asks Amazon Bedrock to check Claude's actions before they run.

Subagents have exceptions. Claude Code doesn't request these checks for subagents on Sonnet 4.5, Opus 4.1, or older models; setting the subagent's `model` field to the full ID of a newer model, such as Sonnet 5, gets them. Subagents on Haiku 4.5 and Opus 4.5 are checked only on Claude Code v2.1.341 or later.

For the main conversation on a direct connection, `/status` can confirm the checks on v2.1.319 or later, after a reply in auto mode on a supported model.